# Worked example: dispatching from a plan-mode session in Claude Code

Priya is working in a Claude Code session in plan mode. She presses `←`, which backgrounds the session and opens agent view (a research preview). The backgrounded session stays in plan mode, because `←` and `/bg` preserve whatever permission mode a session had.

She then dispatches a new task into a directory whose `.claude/settings.json` contains:

```json
{
  "permissions": {
    "defaultMode": "acceptEdits"
  }
}
```

**Step 1: the lookup order.** In an agent view opened with `←`, the target directory's `permissions.defaultMode` is considered first. The mode of the originating session is the fallback.

**Step 2: the comparison.** Claude Code orders modes from least to most permissive:

1. plan
2. Manual and `dontAsk`
3. `acceptEdits` and auto, each counting as more permissive than the other
4. `bypassPermissions`

A `defaultMode` from the project's `.claude/settings.json` or `.claude/settings.local.json` is refused if it is more permissive than the originating session's mode. `acceptEdits` ranks above plan, so it is refused.

**Result.** The new session starts in plan mode.

**Variation A.** Priya moves the same `defaultMode` into `~/.claude/settings.json`. Her next dispatch from the plan-mode session starts in `acceptEdits`.

**Variation B.** She comes from an auto session with the project file unchanged. Since `acceptEdits` counts as more permissive than auto, the project value is refused there too.

**Variation C.** The project file sets `auto`. That value has no effect from a project file, because `auto` and `bypassPermissions` work only from managed settings, a `--settings` file, or `~/.claude/settings.json`.